# Design note: the data layer of the Kotlin MCP weather server

The Kotlin example server for the Model Context Protocol (MCP) offers two tools backed by the National Weather Service (NWS) API at `https://api.weather.gov`. `get_alerts` requires `state`, a two-letter US state code string (CA, NY), and `get_forecast` requires the numbers `latitude` and `longitude`. The choice of NWS limits forecasts to locations in the US.

## A forecast takes two requests

The extension function `HttpClient.getForecast(latitude, longitude)` first asks `/points/$latitude,$longitude` for information on the coordinates. That response carries a forecast URL in `properties.forecast`, and a second GET to that URL supplies the forecast `periods`. A null URL stops the function with "No forecast URL available".

```kotlin
val points = this.get("/points/$latitude,$longitude").body<PointsResponse>()
val forecastUrl = points.properties.forecast ?: error("No forecast URL available")
val forecast = this.get(forecastUrl).body<ForecastResponse>()
```

## Responses become data classes

Each NWS response shape is a `@Serializable` data class, and `.body<T>()` decodes the HTTP response into it. Examples are `PointsResponse`, `ForecastPeriod`, `AlertsResponse` and `AlertProperties`. Two conventions govern the defaults: a single value is nullable and defaults to `null`, while a list defaults to `emptyList()`.

```kotlin
@Serializable
data class AlertsResponse(val features: List<AlertFeature> = emptyList())

@Serializable
data class AlertFeature(val properties: AlertProperties)

@Serializable
data class AlertProperties(
    val event: String? = null,
    val areaDesc: String? = null,
    val severity: String? = null,
    val status: String? = null,
    val headline: String? = null,
)
```

The nested `properties` object in `AlertFeature` has no default. `PointsProperties` follows the nullable convention with `val forecast: String? = null`, which explains the `?: error(...)` check above. The HTTP client installs `json(Json { ignoreUnknownKeys = true })`, and the classes declare just the fields that the server formats.